On an older server, a developer maintains a script that summarizes warehouse shift reports with Claude. He asks `pip` to upgrade `anthropic`, yet the installed version still begins with 0, although 1.x has been published. He suspects a stale cache.

The cause is the interpreter. The server runs Python 3.9, and the `anthropic` Python SDK 1.x requires Python 3.10 or newer. On 3.9, `pip` simply keeps resolving the last 0.x release. The script continues to run on that release, and nothing breaks until the project moves to a newer Python.

He can confirm which version is installed with one command:

```bash
python -c "import anthropic; print(anthropic.__version__)"
```

Getting 1.x onto that machine starts with moving it to Python 3.10 or later.